A developer maintains a small wrapper that appends `order_by=connector_name&order=asc` to every usage request so that lists come out alphabetically. It ran cleanly until a teammate asked for a breakdown by product, and now those calls fail with 400.

The rule belongs to the Claude API's Get Connector Usage endpoint, `GET /v1/organizations/analytics/connectors` (Claude Enterprise plan, API key with the `read:analytics` scope). Explicitly sending `order_by=connector_name`, or sending `order` without `order_by`, returns 400 if the request also has `group_by[]` or a filter on `product`, `rbac_group_id` or `user_id`. Removing only `order_by` is not enough, because the leftover `order` triggers the same error.

The wrapper should omit both parameters on such requests, or name a metric to sort by:

```
GET /v1/organizations/analytics/connectors?date=2026-03-10&group_by[]=product&order_by=distinct_user_count
```